# Comparing Operation ID Styles in the Zoom Phone API

An operation ID is the name given to one method on one path. The Zoom Phone API does not style these names uniformly, as three tags show in the endpoint inventory kept by the Zoom plugin in Anthropic's knowledge-work-plugins repository.

**IVR: lowercase verbs.** The tag's two operations share the path `/phone/auto_receptionists/{autoReceptionistId}/ivr`. Retrieving an auto receptionist's IVR with GET is `getAutoReceptionistIVR`, and updating it with PATCH is `updateAutoReceptionistIVR`.

**Monitoring Groups: lowercase, with `create` for a new group.** On `/phone/monitoring_groups`, the GET that lists an account's monitoring groups is `listMonitoringGroup`, in the singular, and the POST that makes a new group is `createMonitoringGroup`.

**Outbound Calling: mixed case and a template.** Each ID has the level name (Account, Site, User or CommonArea) inserted after its verb. The verbs `list` and `delete` begin in lowercase, but `Get`, `Add` and `Update` begin with a capital. The account level, whose path prefix holds no ID, shows all six forms.

| Path | Operation IDs |
|---|---|
| `/phone/outbound_calling/countries_regions` | `GetAccountOutboundCallingCountriesAndRegions`, `UpdateAccountOutboundCallingCountriesOrRegions` |
| `/phone/outbound_calling/exception_rules` | `listAccountOutboundCallingExceptionRule`, `AddAccountOutboundCallingExceptionRule` |
| `/phone/outbound_calling/exception_rules/{exceptionRuleId}` | `deleteAccountOutboundCallingExceptionRule`, `UpdateAccountOutboundCallingExceptionRule` |

Replacing `Account` with another level name yields that level's ID, for example `AddSiteOutboundCallingExceptionRule`, `listUserOutboundCallingExceptionRule` or `GetCommonAreaOutboundCallingCountriesAndRegions`. The conjunction also shifts between the two country operations: the read ends in `CountriesAndRegions`, and the update ends in `CountriesOrRegions`.